An airport information kiosk written in Java quits listening to a streamed answer as soon as it learns that `claude-sonnet-4-6` has declined the traveler's question. Its developer suspects that leaving early will look like a network failure and that half an answer will stay in the history.

That doesn't happen with the SDK thread helper for message threads (beta), which the kiosk calls through `thread.sendStreaming(...)`. If the application stops reading after the stream has shown `stop_reason: "refusal"`, the helper counts the turn as a refusal. It keeps none of that turn, takes back the messages given to the call, and opens a new thread with a create request on the next turn. The kiosk should then send a rephrased message.

Timing matters here. For a stream that simply ends partway through a response, the helper keeps the finished blocks and any text that arrived.